# Worked Example: Three Bugs in a macOS Zoom Video SDK App

This hypothetical walkthrough applies the "macOS Common Issues" guide from the partner-built Zoom plugin for Claude, which is kept in Anthropic's `knowledge-work-plugins` GitHub repository. A developer is building a Mac app on the Zoom Video SDK and meets three problems in turn.

**Bug one: a framework will not load.** The guide files this under framework/load issues. Following it, the developer opens the app's Xcode target and validates its embed/sign settings. She then checks that the architecture and the minimum macOS version are compatible.

**Bug two: the microphone is unavailable.** The guide groups camera, microphone and share failures together and applies the same checks to all three. She begins with the macOS privacy permission prompts and the app entitlements, the capabilities that the app declares. Next she confirms the device selection and the active session state.

**Bug three: the participant list is wrong after a reconnect.** This fits the category that the guide calls "Render or participant state mismatch". Its first instruction reads: "Reconcile UI updates with delegate event order." Delegate events are the callbacks that tell the app about changes, so she compares the sequence in which they arrive with the sequence in which her interface updates. The second instruction reads: "Handle reconnect and window lifecycle transitions explicitly." She therefore adds deliberate handling for the reconnect and does the same for her app's window lifecycle transitions.